# Design note: the two optional permission tabs on Claude Enterprise custom roles

A custom role on a Claude Enterprise plan has two tabs that an administrator may leave unconfigured: Permissions and Connectors. They sit next to each other under Organization settings > Roles, and skipping them leads to different outcomes.

**Permissions: skipping means no admin access.** This tab delegates admin settings, for example billing, user management or privacy, to people who don't hold the Owner role. When it is not configured, the role carries no admin access at all, and Owners and Primary Owners remain the only administrators.

**Connectors: skipping means defaults apply.** This tab controls which connectors the role can use and which of their tools. An unconfigured role is not cut off from connectors. Roles that already exist when Anthropic enables connector permissions for the organization receive the "All connectors" grant at "Always allow." Since no grant is more permissive, the organization-wide tool policy is the only thing setting each member's effective ceiling at that point, and nobody's access grows or shrinks on enablement.

**Consequence for administrators.** On the Permissions tab, configuration adds access that was absent, such as giving a "Finance" role the Billing area. For roles seeded at "Always allow," the first pass through the Connectors tab works in the other direction and narrows access from that baseline. Connector permissions cover only connectors that an Owner or Primary Owner has already added under Organization settings > Connectors and connected with admin credentials.